**Q: If our setup token gets revoked, does every CA it registered on the MCP tunnel get dropped along with it? We're on Claude Enterprise.**

It doesn't. A certificate authority (CA) that a setup token added stays on the tunnel after the token is revoked, so revocation is only part of the cleanup.

An Owner performs the revocation in claude.ai, under **Setup tokens** on the tunnel's page. Next, print the CA fingerprints of the tunnel's installs and have the Owner compare them with the entries under **Certificates** on the same page.

Do this once for each setup token. If two tokens were created for the tunnel, each one gets its own revocation and its own fingerprint comparison. If no setup token was ever created for the tunnel, you can skip these steps.